**Q: Code search says the merged fix isn't in the file, which can't be true. What would the On-Call Kit have me do?**

Suspect the measuring instrument before the system. That advice comes from the kit's deploy-rollout triage reference, a fictional worked example in anthropics/oncall-kit. It applies when evidence says something impossible, such as "the merged fix isn't in the file", and you read that evidence through a cache, a contents API or a search tool. Caches serve stale reads, and some search tools silently skip files they mis-detect as binary. The recommended steps are to pin your reads to a commit SHA and to re-run the search with those detection quirks ruled out.